**Lab: computing prompt cache read costs per model in Python, starting from Claude Mythos 5**

A cache read is the charge for input tokens served from the prompt cache. It is a percentage of the model's base input price, and the percentage depends on the model. This script prices 200 million cached tokens on four models.

```python
# model: (base input $/MTok, cache read share of base input price)
RATES = {
    "Claude Mythos 5":   (10, 0.10),
    "Claude Fable 5.2":  (8, 0.025),
    "Claude Opus 5.6":   (4, 0.05),
    "Claude Sonnet 5.6": (2, 0.05),
}

for model, (base, share) in RATES.items():
    print(model, round(200 * base * share, 2))
```

The results are $200 for Claude Mythos 5, $40 for Claude Fable 5.2, $40 for Claude Opus 5.6 and $20 for Claude Sonnet 5.6.

**Reading the numbers.** Base prices explain only part of the spread. Per million input and output tokens, Claude Mythos 5 costs $10 / $50, Fable 5.2 costs $8 / $40, Opus 5.6 costs $4 / $20, Sonnet 5.6 costs $2 / $10, and Claude Haiku 5.5 starts from $0.10 / $0.50. Claude Mythos 5 is 25% above Fable 5.2 on base input, yet its cache reads cost five times as much, because 10% applies instead of 2.5%. All five models share a 1M-token context window and a 128K maximum output.

**Extending the table.** The 2.5% share also covers Claude Mythos 5.2, Mythos 5.1 and Fable 5.1. The 5% share also covers Claude Opus 5.5 and Sonnet 5.5.

**A second discount to model.** Claude Mythos 5 requests sent through the Batch API get 50% off input and output. Add a function that halves the base prices, and confirm that it returns $5 and $25 per million tokens.